**Reaching Anthropic's own sites from a Claude Code cloud session**

A Claude Code cloud session that needs api.anthropic.com or code.claude.com can reach both in a newly created environment. The same holds for claude.com, claude.ai, docs.claude.com, platform.claude.com, support.claude.com, anthropic.com and www.anthropic.com. These are the Anthropic entries of the default allowed domains, the list that applies when network access is **Limited** and **Allow package managers** is checked. Under the unified HIPAA configuration, check its own rules for reachable domains.